**Q: We have a federation rule's ID, and I'd like our Go service to look it up, edit it and eventually archive it. What does each call need?**

Each call needs a context, the `federationRuleID` string and a params struct. In the Anthropic Go SDK, these are beta methods of `client.Beta.Organization.Federation.Rules`, and all of them return `*anthropic.BetaFederationRule` with an error.

`Get` uses `anthropic.BetaOrganizationFederationRuleGetParams` and sends GET /v1/organizations/federation_rules/{federation_rule_id}. `Update` uses `anthropic.BetaOrganizationFederationRuleUpdateParams` and sends POST to the same path. `Archive` uses `anthropic.BetaOrganizationFederationRuleArchiveParams` and sends POST /v1/organizations/federation_rules/{federation_rule_id}/archive.

```go
rule, err := client.Beta.Organization.Federation.Rules.Get(ctx, federationRuleID, getParams)
rule, err = client.Beta.Organization.Federation.Rules.Update(ctx, federationRuleID, updateParams)
rule, err = client.Beta.Organization.Federation.Rules.Archive(ctx, federationRuleID, archiveParams)
```